Oluwaseun, a backend engineer, is tired of looking in three places to learn which URL accepts which payload and what it sends back. He wants one file that holds all of it.

The Canopy build plan, a spec for a JIRA-like app in the archived repository anthropics/riv2025-long-horizon-coding-agent-demo (`prompts/canopy/BUILD_PLAN.md`), defines such a file: `shared/src/endpoints.ts`, an endpoint route map that ties routes to request and response schemas. It exports one `endpoints` object declared `as const`. Each entry has a `method`, a `path` and a `response` Zod schema, plus a `body` or `query` schema when the route takes one:

```typescript
export const endpoints = {
  createProject: { method: 'POST', path: '/projects', body: CreateProjectSchema, response: ProjectSchema },
} as const;
```

The schemas are imported from `./schemas` in the same `shared/` package that both frontend and backend take their types from.